**Pseudocode for a resumable backfill of the Compliance API Activity Feed? Unsure what the very first run sends.**

The first run omits `after_id` to start from the beginning, and later runs begin at the stored cursor. Because activities are sorted newest first, each step moves toward older ones:

```text
cursor = stored_cursor
loop:
  if cursor is not null:
    page = GET /v1/compliance/activities?after_id={cursor}&limit=100
  else:
    page = GET /v1/compliance/activities?limit=100
  store(page.data)
  if page.last_id is not null:
    cursor = page.last_id
  if not page.has_more: break
persist(cursor)
```

Two fields drive the loop: `last_id` becomes the next `after_id`, and `has_more` turning `false` ends it. Persist the final `last_id` only after every page it covers has been stored.